**Q: I run an MCP server on my laptop. Why doesn't Claude's advanced research ever call its tools?**

That's a current limitation: advanced research in Claude is not able to invoke tools from local MCP servers. A local MCP (Model Context Protocol) server runs on your own machine, while a remote MCP server is hosted on the internet and added to Claude as a custom connector. Research can invoke tools from your connectors, and it does so automatically without further approval. If you connect a remote server for use with Research, disable any tools that can take write actions in external applications and review Claude's approval request carefully.